While waiting for Anthropic's decision, the team building a construction-bid summarizer drafts two launch plans, one for a yes and one for a no. The second plan says "fix it and resubmit the same afternoon," and the first includes reconnecting all pilot contractors.

Both need correcting under the rules for Linked billing apps, part of the Claude Platform OAuth beta. On approval the app is live: its status on the OAuth apps page of the Claude Console reads **Active**, and **Who can link** reads **Any Claude user**, so any eligible customer can link an organization. The Console hides the **Test users** list, but test users' connections stay, so the pilots don't reconnect. If the result is **Not approved**, the team can't publish the app again themselves, which rules out the same-day resubmission.